**Q: I thought Pinecone was the whole knowledge base in the Claude LangChain RAG example. Why is Voyage AI in there too?**

Pinecone is half of it. In the Claude Cookbook tutorial "Claude RAG agents with LangChain v1" (March 14, 2024, Python), building the knowledge base takes two things.

The first is embeddings, meaning vector representations of the text. The tutorial creates them through LangChain's `VoyageEmbeddings` class, backed by Voyage AI's embedding models, and those models need an API key.

The second is a vector database, where the embeddings are stored and queried. That job goes to Pinecone, which requires a free API key of its own.

So Voyage AI turns the text into vectors, and Pinecone holds those vectors and answers queries against them.